**Q: I'm new here and on a Pro plan. Can I use cloud scheduled tasks in Claude Code, and where do I make one?**

Yes, Pro is included. Claude Code cloud scheduled tasks, formerly called routines, are available on Pro, Max, Ultra, Team, and Enterprise plans, in research preview.

Create and manage them on the web at claude.ai/code/routines, or from the Claude Code CLI with this command:

```
/schedule
```

On Team and Enterprise plans, the organization's **Scheduled tasks** toggle must also be on. Enterprise members whose access is managed with custom roles need a role that includes the scheduled tasks permission as well.